**Q: New to this. For a scroll action in the Claude beta Messages API's computer toolset, what's the minimum the input has to contain, and how is the distance measured?**

The input type is `BetaComputerScrollInput`, and two of its fields are required. The first, `scroll_amount`, is a number giving how many "clicks" of the scroll wheel to perform, so distance is counted in wheel clicks. The second, `scroll_direction`, has the type `BetaComputerScrollDirection` and takes one of four strings: `"up"`, `"down"`, `"left"` or `"right"`. Both vertical and horizontal scrolling are therefore covered. A minimal input for two wheel clicks to the left is:

```json
{
  "scroll_amount": 2,
  "scroll_direction": "left"
}
```

With no `coordinate` given, the scroll takes place at the current cursor position.